Prompt caches on the Claude API are isolated by workspace, the unit that separates projects, environments or teams inside a Claude Platform organization. A cache that belongs to one workspace isn't shared with requests running in another. The same isolation applies on some cloud platforms. It isn't a rule to assume for every cloud platform, so check the behavior of the one you deploy on.